**Q: Which files does the Clinical Trial Forecast scoping prompt read?**

A: In Anthropic's anthropics/life-sciences repository, the Clinical Trial Forecast skill's `forecast_scope.md` prompt has Claude read up to three files:

- `question.md`: the person's request, verbatim. It names the trial and may say what counts as success, which decision the forecast informs, or where to look.
- `raw/ctgov/{{focal_nct}}.json`: the registry record of the focal trial, meaning the trial being forecast. `{{focal_nct}}` stands for its NCT id.
- `intake/notes/background.md`, if it exists: background that the person supplied.

Claude is told to treat the background as confidential unless it is plainly public, such as a press release or a publication.